The IT director of a large law firm is rolling out community-built legal add-ons to many lawyers and wants installs limited to origins the firm has chosen. A warning that can be passed over is not enough for him. For enterprise and firm deployments, the README of the Legal Builder Hub plugin, in Anthropic's claude-for-legal repository, advises restrictive mode.

He sets it in `allowlist.yaml`, the admin-controlled file declaring which registries, publishers and MCP connectors community skills may use:

```yaml
mode: restrictive
```

He then populates the `registries`, `publishers` and `connectors` lists. In restrictive mode the installer refuses to fetch, analyze or install anything from an unlisted source. The default `permissive` mode only warns on off-list items. The allowlist is checked before the installer reads any third-party content.